To examine one business in depth, the SearchAtlas Toolkit plugin for Claude collects six kinds of SearchAtlas information: OTTO project data, the brand vault, Site Explorer, GBP (Google Business Profile), pay-per-click (PPC) and LLM visibility. The result is a structured report that carries actionable recommendations. The command that produces this single-business deep dive is `/business-report`.